**Extra usage and file suggestions from a phone**

Commuting by train, Hye-jin steers the Claude Code session on her desk computer from her phone. She used to type long file paths from memory, and anything involving extra usage had to wait until she was back at her keyboard.

She is using Remote Control, which connects mobile and web clients to a Claude Code session. Claude Code 2.1.113, released April 17, 2026, extended it in two ways. The `/extra-usage` command began working from Remote Control clients on mobile and web. Those clients also became able to query `@`-file autocomplete suggestions, the file names offered when a file is mentioned with `@`.

From the train, Hye-jin can send:

```text
/extra-usage
```

To point Claude at a file, she starts with `@` and relies on suggestions instead of recalling the path.